**Upper or mixed case for the output format class in Claude's SDKs?**

The answer depends on the language, which matters to anyone who maintains structured outputs code in more than one. In Ruby the question can be avoided, since a raw schema can travel in an ordinary hash containing `type: "json_schema"`. Rust capitalizes only the first letter of "Json", giving `JsonOutputFormat`, constructed with `JsonOutputFormat::new(...)`. PHP writes the acronym in full capitals, giving `JSONOutputFormat`, constructed with `JSONOutputFormat::with(schema: ...)`. Each one supplies the `format` in the request's output config.